When code that used thinking is changed to turn it off, leftover settings in the Claude API `thinking` object cause a 400 error. Any `display`, `budget_tokens` or `block_binding` field has to be removed. What remains is a single field, `type`, set to `"disabled"` on models that accept it or to `"between_tools"` on Claude Sonnet 5.5. A Claude Sonnet 5.5 request would carry:

```json
{
  "thinking": {"type": "between_tools"}
}
```